The stop reason `tool_use` is the condition for running tool calls in an application that consumes a Claude Messages API stream. The stop reason is reported in a `message_delta` event near the end. Block-level events are not the test: a `tool_use` content block can stay open, never receiving a `content_block_stop` event, and no other block follows an open block.